On a Windows PC, smaller Claude Science (beta) jobs can use the virtual machine on that PC. To attach the Linux environment as your own compute instead, open its Ubuntu terminal, run the **Add compute** command, and don't close the terminal afterward. SSH is the fallback should that fail. These are the steps for connecting Windows Subsystem for Linux, or WSL.